**Case study: extending an AWS-based EFS design to Google Cloud**

A platform team had run Enterprise Frontier Safeguards (EFS), the beta that writes Sealed Safety Data (encrypted prompts, responses and model reasoning) to customer-owned storage, on Claude Platform on AWS. A new product group wanted Claude Models on Google Cloud (Anthropic managed), and the team went through its design to see what carried over.

The existing design had three workspaces, each with its own Amazon S3 bucket selected in the Claude Console, and customer-managed encryption keys in AWS KMS. S3 is the only bucket provider that Claude Platform on AWS supports.

Neither the storage nor the keys transferred. On Claude Models on Google Cloud (Anthropic managed), the bucket is in Google Cloud Storage and customer-managed encryption keys (CMEK) are in Google Cloud KMS. One engineer remembered being offered a choice between Amazon S3 and Google Cloud Storage. That choice belongs to Claude Platform, the Claude API set up in the Claude Console, and to neither of the two platforms in this project.

The one-bucket-per-workspace layout also needed a second look. Claude Platform and Claude Platform on AWS support it, but Anthropic limits the number of buckets and workspaces for Google Cloud Storage. The team therefore raised the layout with its Anthropic account team before creating any buckets.

The review turned up one item on the AWS side as well. Access Transparency, which records access to customer data by Anthropic personnel for everything it covers, turns on for one workspace at a time on Claude Platform on AWS. The team checked it in each of the three workspaces separately.